**The `sources` block in `anthropic_beta_claude_tag_slack_channels`**

`items.sources` is a read-only block on each channel returned by the Anthropic Terraform provider's `anthropic_beta_claude_tag_slack_channels` data source. For every setting, it reports the settings level (the channel itself or a level above it, such as the workspace) from which the value in `settings` comes. The block has six members: `enabled`, `environment_id`, `guest_policy`, `instructions`, `model` and `reply_mode`.

```hcl
data "anthropic_beta_claude_tag_slack_channels" "example" {
  slack_workspace_id = "T0123ABCD"
  include_inherited  = true
}

output "sources" {
  value = data.anthropic_beta_claude_tag_slack_channels.example.items[0].sources
}
```